**Whose IP range goes under `anthropic`?**

An elevator maintenance firm is installing its first Claude Enterprise connection on a cluster where pods may reach only approved destinations. All traffic leaves through a gateway at `10.20.0.15` on port 3128, and the developer is unsure where to approve it.

The Helm chart for an MCP tunnel in Claude Enterprise has an egress policy, configured under `networkPolicy` in `values.yaml`. Omit that block unless the policy is in use. On a new install behind a forward proxy, the `anthropic` key takes the proxy's own port and IP ranges:

```yaml
networkPolicy:
  egress:
    enabled: true
    anthropic: {port: 3128, cidrs: [10.20.0.15/32]}
    mcpServers:
      - {cidr: 10.0.12.7/32, port: 9000}
```

The firm lists all of its MCP servers under `mcpServers`, including those in the release's namespace. A stack that is already running differs: there, `anthropic` stays unchanged at first, because a new value can cut the old pods' connections.